Removing everything that Claude Code has stored about one project takes a single command as of version 2.1.126. Four kinds of state are deleted together: the project's transcripts, its tasks, its file history and its config entry. The command that does this is `claude project purge`, which takes a `[path]` argument and accepts the flags `--all`, `--dry-run`, `-i` (long form `--interactive`) and `-y` (long form `--yes`).

```bash
claude project purge --interactive
```